**How to Get Started with TreppMCP**

TreppMCP is Trepp's connector on the Claude marketplace. It delivers Trepp's data, analytics and market intelligence on commercial real estate (CRE), CMBS (commercial mortgage-backed securities), CRE CLO (collateralized loan obligations in commercial real estate) and Lending straight into AI workflows. Trepp says the connector carries four decades of trusted commercial real estate and structured finance intelligence to a user's AI.

**Step 1: Check whether you are a Trepp client.** People who are not clients can request access to TreppMCP at https://www.trepp.com/request-more-info-on-treppmcp-claude.

**Step 2: Find the marketplace listing.** The TreppMCP page is at https://claude.com/marketplace/plugins/treppmcp, and it carries an "Add to Claude" link that opens in a new tab.

**Step 3: Learn the tool names.** The connector lists 16 tools, shown here in their listed order:

```
get_bonds
get_comparables
get_deal
get_entity
get_financials
get_leases
get_loans
get_proforma
get_property
get_usage_summary
get_articles
get_bond_pricing
get_portfolio
get_market_data
search_bonds
search_properties_loans
```

Fourteen of these names begin with `get_`, and the last two begin with `search_`. Three mention bonds: `get_bonds`, `get_bond_pricing` and `search_bonds`. Loans appear in two names, `get_loans` and `search_properties_loans`, and the second of those also names properties, as `get_property` does.